**Q: Okay, I've got the CockroachDB plugin installed in Claude Code and my connection variables are set, but I'm staring at a blank prompt. What kinds of things should I ask it?**

The CockroachDB plugin's marketplace listing suggests several prompts to try, ranging from basic exploration to deployment planning:

- "List all tables in my database and describe their schemas"
- "Write an optimized query to find the top 10 customers by order volume"
- "Analyze the EXPLAIN plan for this slow query and suggest indexes"
- "Review my schema for write hotspot risks"
- "Help me plan a multi-region deployment for this cluster"

For autonomous deep-dive diagnostics, the listing points to the plugin's DBA agent instead.